**`structuredContent` in an MCP tool result**

`structuredContent` is a field of a Model Context Protocol (MCP) tool result that holds data the application can use directly. The TypeScript client in the "Build an MCP client" tutorial (MCP docs, 2026-07-28) gives a small example of such use. After `callTool` returns, it tests whether the field is an array and, if so, adds the number of items to the text shown to the user:

```typescript
if (Array.isArray(result.structuredContent)) {
  finalText.push(
    `[${toolUse.name} returned ${result.structuredContent.length} items]`,
  );
}
```